# Comparison: Provider-Specific Changes in Claude Code, June 2026

Claude Code reaches models through the Claude API or through third-party providers. Some June 2026 changes were tied to one route, so the provider decides which of them apply.

| Route | Change | Release |
|---|---|---|
| Claude API | Thinking controls disabled thinking on models that think by default | 2.1.166, June 6 |
| Vertex, Foundry | Default 5-minute idle timeout restored | 2.1.169, June 8 |
| Amazon Bedrock | Region read from `~/.aws` config files | 2.1.172, June 10 |

**Claude API.** Version 2.1.166 made three controls disable thinking on models that think by default: `MAX_THINKING_TOKENS=0`, `--thinking disabled` and the per-model thinking toggle. Third-party providers were unchanged.

```bash
MAX_THINKING_TOKENS=0 claude
claude --thinking disabled
```

**Vertex and Foundry.** With the timeout restored in version 2.1.169, a stream that stalled was aborted and no longer hung indefinitely. Users who did not want the timeout could set `API_FORCE_IDLE_TIMEOUT=0`.

**Amazon Bedrock.** The config files were consulted when `AWS_REGION` wasn't set, an order that matched AWS SDK precedence. The `/status` command showed the origin of the region in use.

One further change in version 2.1.166 was defined by the type of error. A fallback model is a model configured to stand in for the primary one. When the API rejected a turn with an unexpected non-retryable error, Claude Code retried that turn once on the fallback model. Errors about auth, rate limits, request size or transport were not part of this retry and continued to appear immediately.